**Q: I want to query ten years of Claude spend, minute by minute, up to the second, with my regular key. Will the analytics endpoints allow that?**

Check each of those assumptions, because the Usage and Cost Analytics API on Claude Platform has constraints on all of them. It queries usage and cost data by dimensions and filters, under these conditions:

- It has a beta header.
- Date ranges and time buckets have limits.
- Data freshness is documented, so confirm it before expecting live numbers.
- Credentials are specified per organization type and platform, so your regular key may not be the right one.

The specifics are at `https://platform.claude.com/docs/en/manage-claude/usage-cost-analytics-api.md`. That page also has a migration table for anyone moving from the legacy reports.